For creating or changing a DevExpress XtraReport layout in Visual Studio or JetBrains Rider, the Dx Reporting plugin for Claude supplies an agent in addition to its six skills. According to the marketplace listing, the agent handles both `.Designer.cs` files and the Report Designer surface. It is named DevExpress Report Designer Expert.